**We're moving our Claude Managed Agents webhook receiver to a new domain. Can I just put a 301 on the old URL?**

Don't do that. Claude Managed Agents webhooks (beta) never follow redirects, and any `3xx` response disables the endpoint on the first attempt, with no retry. The endpoint's `disabled_reason` then reads `auto-disabled: endpoint URL returned a redirect (3xx)`.

Move the endpoint this way instead:

1. Add a new endpoint in the Claude Console with the new URL and the same event types.
2. Update `ANTHROPIC_WEBHOOK_SIGNING_KEY`, the environment variable used to verify deliveries, because the new endpoint has its own signing secret.
3. Delete the old endpoint.

The new `whsec_` secret is shown only once, at creation, so store it at that moment.